**Looking for the terms behind a company login**

A translator employed by a publishing house wants to read the terms that cover her use of Claude at work. She searches the web, finds terms written for individual subscribers, and is unsure whether they are hers.

Her publisher is on the Team plan, which together with the Enterprise plan makes up Claude for Work. Use of a Claude for Work plan account is governed by the agreement between Anthropic and the organization. The Consumer Terms of Service she found do not apply to Claude for Work use where Anthropic acts as the data processor.

To learn what the agreement says, she should contact the publisher's Primary Owner, the person the organization has designated to manage Work accounts and their data. That is the route for any member wanting details of the agreement.